"The feature is HIPAA eligible, so why can't today's patient list go in the tool definition?" The question comes from a developer at an allergy clinic who wants Claude to pick only from real names when it logs injections.

The answer lies in how strict tool use stores its parts. When a tool has `strict: true`, the Claude API compiles its `input_schema` into a grammar and caches the compiled schema separately from message content, for up to 24 hours since last use. Cached schemas do not receive the protections for protected health information (PHI) that prompts and responses receive. A patient list written into the schema would sit in that cache without those protections, which is why PHI is prohibited in tool schemas despite the feature's HIPAA eligibility.

The developer should declare a plain string field and send the day's names in the prompt.